A museum's visitor app answers questions from a set of exhibit texts. Its developer, Kwame, asked the model in his prompt to name the text behind each statement. Since nothing in that prompt constrains the references, he also wrote a checker that compares every named title with his folder and discards the ones that do not match.

The citations feature of the Claude API gives him a firmer footing. It will not return citations pointing to documents or locations that were not provided as valid sources, and this is one of its advantages over prompt-based citation techniques like his.

To use it, Kwame sends each exhibit text in the request as a `document` content block with a `title` and with `"citations": {"enabled": True}` (Python syntax). Each citation in the response then refers to material that he supplied, identified by `document_title` and `cited_text`. The feature works on all current Claude models.